**When `cd` sticks between Bash commands in Claude Code**

Whether Claude stays in a new directory after running `cd` in Claude Code's main session depends on how that Bash command finished. An exit code other than 0 prevents the carry-over, and so does leaving the command running in the background. The final location matters too: it has to be within the project directory or one of the additional working directories. If you'd rather a `cd` never affect later commands, turn the carry-over off by setting the environment variable `CLAUDE_BASH_MAINTAIN_PROJECT_WORKING_DIR` to `1`.